Long sessions in a wedding planner's assistant start out crowded. Catering rules, venue contract checklists and seating-chart methods all sit in context from the first message, although a given conversation usually touches only one of them.

Agent Skills on Claude Platform address this through progressive disclosure, in which Claude loads information in stages. The developer makes each topic a Skill, a directory with a `SKILL.md` file, and content then arrives on three schedules:

1. Metadata (`name` and `description`) is always loaded, at startup.
2. Instructions (the `SKILL.md` body) load when the Skill is triggered.
3. Resources (bundled files) load as needed.

When a planner asks `claude-opus-4-7` about seating, the seating Skill's instructions come in while catering and contracts remain a name and description each. The staging ensures that only relevant content occupies the context window at any given time.